`delete` on `client.beta().sessions()` removes a single session of Claude Managed Agents (beta) when called from the Anthropic Java SDK. The session is picked out by its ID, which the object returned at creation exposes as `session.id()`. It is a different call from `client.beta().environments().delete(...)`, which targets an environment and takes an environment ID.

```java
client.beta().sessions().delete(session.id());
```